**Questions and answers: where Claude Code can connect**

The answers below reflect Anthropic's enterprise guide to securing coding agents, dated November 23, 2026.

*How does an admin limit the sites a local session can reach?*
The setting `sandbox.network.allowedDomains` holds a managed list of approved sites. Developers can extend that list unless the admin also sets `allowManagedDomainsOnly`, after which only the admin's list counts.

*Does that list govern every web request?*
No. It covers shell commands. The WebFetch tool has to be limited separately, with its own permission rules.

*What can a cloud session reach by default?*
It can reach Anthropic's trusted list: package registries, GitHub and cloud SDKs. The alternative is the network access that organization Owners set on each shared environment. Connector traffic, GitHub traffic and Anthropic API traffic aren't limited by this setting.

*Can one allowlist be imposed on all Anthropic-hosted cloud environments?*
No. Anthropic-hosted environments have no organization-wide allowlist. An organization that needs to lock cloud connections uses self-hosted environments, which are in public beta. There, the organization's own network boundary limits connections.

*How are connectors controlled?*
Connectors have their own list. `allowedMcpServers` names the approved ones, and developers can add more. With `allowManagedMcpServersOnly`, the admin's list is the only one that counts.

*Is any connector exempt from that list?*
Yes. Connectors that the desktop app delivers skip it, and they are limited in organization connector settings.